# Two credentials for the Activity Feed, side by side

The Activity Feed of the Claude Compliance API, which serves an organization's recorded activity events, accepts two kinds of key. Both reach it through the `read:compliance_activities` scope, but they acquire that scope differently.

| | Compliance Access Key | Console Admin API key |
| --- | --- | --- |
| Prefix | `sk-ant-api01-` | `sk-ant-admin01-` |
| Creator | Primary owner or organization owner, in claude.ai | Organization admin, in the Claude Console |
| How it gets feed access | The creator selects the scope | The key is created while the Compliance API is on for the organization |
| Later changes | Scopes are immutable | Never gains more Compliance API scopes |
| Shell variable | `ANTHROPIC_COMPLIANCE_ACCESS_KEY` | `ANTHROPIC_ADMIN_KEY` |

An audit pipeline that does nothing but read the feed is fully served by `read:compliance_activities`. When a Compliance Access Key with that scope covers a Claude Enterprise parent organization, it returns events for the parent and for every linked organization beneath it.

Neither key can be upgraded. Different scopes on a Compliance Access Key mean creating a replacement and then deleting the original. A Console Admin API key has one more possible reach, Safety Cases and Safety Notices, and it gets that only if the Safety Cases API was available to the organization at the time of creation.

A team holding both keys exports them under separate names, so the Admin API key doesn't overwrite the other:

```bash
export ANTHROPIC_COMPLIANCE_ACCESS_KEY=sk-ant-api01-...
export ANTHROPIC_ADMIN_KEY=sk-ant-admin01-...
```

Anthropic's cURL examples for the Compliance API read `$ANTHROPIC_COMPLIANCE_ACCESS_KEY`. To call the Activity Feed with the Admin API key, put `$ANTHROPIC_ADMIN_KEY` in its place.